Organization-wide sharing, a setting in Organization settings > Artifacts, determines who can see work that "Move everything" brings from standalone Claude Design into Claude. With it off during the move, work arrives shared only with its owner and the people added by name. With it on, a published design system that isn't private can arrive shared with everyone in the organization. To review these beforehand, open the Design systems tab in the standalone version in list view and check the Published column. Organizations with the HIPAA-ready configuration follow different sharing rules, under which projects arrive private to their owner.